**I always write my question first and paste the big report underneath, like an email attachment. Is that the right order for Claude?**

Reverse it for large inputs. When you work with long documents or data-rich material of 20k+ tokens, put that material near the top of the prompt. Your query, your instructions, and any examples should come below it. This ordering improves performance across all Claude models.

```xml
<documents>
  <document index="1">
    <source>annual_report_2023.pdf</source>
    <document_content>
      {{ANNUAL_REPORT}}
    </document_content>
  </document>
</documents>

Analyze the annual report and recommend Q3 focus areas.
```

The `{{ANNUAL_REPORT}}` placeholder stands for the report's text. Claude gets the long-form data first, and the request closes the prompt.